When a question about the Zoom Meeting SDK on macOS comes up, the Zoom plugin for Claude has a fixed starting place for it: `../macos/SKILL.md`. That direction comes from a short reference file meant to serve as a stable pointer for such questions. The file is titled "Meeting SDK (macOS) Pointers" and is stored at `skills/meeting-sdk/references/macos.md` inside the Zoom plugin, which sits in the `partner-built` folder of the GitHub repository `anthropics/knowledge-work-plugins`.